Every Monday, a founder selling packaging to food manufacturers repeats the same hunt for possible buyers and pastes what she finds into scattered spreadsheets. She would like to keep the search, group the results and clear out old groups, and she wants to know which Claude plugin names tools for this.

Seamless, a plugin in the Claude marketplace whose tagline is "Find leads and automate outreach," lists tools for both lists and saved searches. For lists there are three: `create_list`, `get_lists` and `delete_list`. Saved searches have two: `create_saved_search` and `delete_saved_search`. The plugin also lists a tool called `get_my_companies`.

Judged by name, `create_saved_search` matches her wish to keep the Monday search, `create_list` and `get_lists` match grouping and reviewing, and `delete_list` matches the cleanup. According to the listing, Seamless.ai connects prospecting with outreach and campaign management for B2B companies.